Sending bad requests to an application can raise a Sentry error, and in an autofix setup a new error can start an agent session. If that session could get a feature flag turned off with nobody approving, an outsider would in effect be able to disable a feature. Pull requests are covered because a reviewer sees them first, whereas flag changes have no reviewer until someone adds one. For this reason the Sentry autofix quickstart for Claude Managed Agents, in anthropics/claude-quickstarts, makes human approval a condition of its optional LaunchDarkly tool.